# Worked example: grading a reference design in the Anthropic–Diode Computers task

In a joint initiative described on December 12, 2025, Anthropic and the circuit board company Diode Computers had to decide when a reference design generated by Claude counts as correct.

**The problem.** A reference design works out the components a chip needs to be operational. Those can number up to a dozen ancillary parts for a typical chip, including resistors, capacitors and inductors. Designers extract this from hundreds of pages of documentation, where well-structured wiring information can be sparse.

**The assignment.** Claude received a chip's documentation and had to produce a full reference design in Zener, Diode's language for describing PCB schematics. That meant reading many pages, understanding dense technical writing and figures, and writing a full configurable schematic expressing all of the chip's configurations and operating modes.

**Two ways to check the result.** Documentation is often underspecified about the exact components and parameters required. Compare these checks:

- Absolute assertion: "a 20uF capacitor between power and ground"
- Higher-level requirement: "at least 22uF of capacitance between power and ground"

The first asserts that one individual component is present. The second sets a minimum amount of capacitance and names no particular part. Each design was graded with a custom testbench that encoded requirements of the second kind instead of the first. Anthropic's stated aim was a signal to the model that is accurate but not overly restrictive.

**What the grading enabled.** With the task defined and success and failure clearly judgeable, Anthropic and Diode introduced improvements into the training of Claude Sonnet 4.5 and subsequent Claude models so that they would generate better reference designs.